## `except ValueError` around `client.messages.stream()`

`except ValueError` handles tool-input JSON that the Claude API's Python SDK cannot parse at all. In a manual streaming loop whose tools set `eager_input_streaming: True`, the stream iterator raises this error, so the `try` must open before the iteration begins.

```python
try:
    with client.messages.stream(
        model="claude-opus-5-6",
        max_tokens=64000,
        tools=tools,
        messages=messages,
    ) as stream:
        for event in stream:   # ValueError is raised here
            ...
        response = stream.get_final_message()
except ValueError:
    ...  # re-issue the turn, with a retry limit
```

A `try` that held only the `get_final_message()` line would miss it.